Whether an interactive form or dashboard from a Model Context Protocol (MCP) server renders in the chat depends on the client, because host support differs from one client to another. A server author can check the MCP client matrix to see which clients display these interfaces. The feature is defined as an extension to the core MCP specification, and its name is MCP Apps.